`new Anthropic({ dangerouslyAllowBrowser: true })` creates an Anthropic TypeScript SDK client that is allowed to run in a web browser, where the SDK is disabled by default.

```typescript
const client = new Anthropic({ dangerouslyAllowBrowser: true });
```

The use for it is developing or debugging in a browser on your own computer. Pair it with a Developer API key that is scoped to one workspace holding no production data, and give that key a short expiration at the time you create it. Deployed applications, internal ones included, should call the Claude API from a back end, since page code exposes its credentials to anyone who opens it.